A hotel's Wi-Fi drops during round six of tuning a Claude-powered ferry timetable assistant, and the session is gone by morning. The developer had planned to write everything up once the tuning was finished, so she cannot tell which prompt version produced which score.

Hill-climbing on an eval, the workflow behind `/claude-api hillclimb`, is a loop: run a fixed eval, change something in the app, run it again. The loop is meant to survive this kind of interruption. State gets written after every round, never only at the end. It lives in `_state.json` and in the per-round `vN/` directories. A fresh session reads both and picks up exactly where the lost one stopped. Had the ferry assistant's loop been saving state this way, every completed round would still be on disk.